**A killed remote server and the time limit**

Claude Desktop's remote server on an SSH host normally ends its Claude Code engines once the no-connection time limit passes. A remote server that is killed outright, for example when the host runs out of memory, applies no limit from then on. An idle engine under it exits within seconds, and an engine in the middle of a turn runs until that turn ends.